The prospect-intake skill in Anthropic's Claude for Financial Advisors plugin explains how to read entries when `ListConnectors` returns them: Claude should look at `enabledInChat`, not `connected`. An entry with `connected: true` and `enabledInChat: false` is authenticated but switched off for the current chat, so Claude is to tell the advisor they can enable it there and not report it as unconnected. When `connected` is missing or `null`, the status is unknown, which is different from disconnected.